**Q: When the policy-monitor sweep in claude-for-legal finds that our privacy policy just says nothing about a practice, that gets marked REQUIRED, right?**

No, silence is classed as ADVISABLE. Sweep mode in the privacy-legal plugin's policy-monitor skill, from Anthropic's anthropics/claude-for-legal repository, sorts the gaps between approved practices and policy commitments into two classes.

REQUIRED is for a gap where the policy misrepresents current practice. ADVISABLE is for a gap where the policy is silent. So the test is whether the policy gives a wrong picture of what the company does or simply does not address it. Whichever class a gap falls into, the skill tells Claude to quote the current policy, describe the gap and draft suggested language.